Where to look first depends on what is being asked. To find what a team decided, Anthropic's enterprise-search plugin favors chat and email conversations and watches for signals that a conclusion was reached. Recent activity, task trackers and status updates take priority when someone wants a project's status. A hunt for a spec goes to Drive, the wiki and shared docs, and a policy question goes to the wiki and official docs before confirmatory conversations. The plugin's search-strategy skill names these four query types Decision, Status, Document and Factual.